A small business that wants a Claude setup fitted to its own operation has an installable option that supports customization. The owner or a staff member installs it, adjusts it for the business, and comes away with a version tailored to that company. This option is the Claude for Small Business plugin, which Claude Academy also calls the Small Business plugin.